A developer who puts a gateway credential solely in `ANTHROPIC_CUSTOM_HEADERS` gets no model discovery request from Claude Code at all. Discovery needs a resolved value for at least one of its two credential headers, `Authorization` or `x-api-key`, from a source such as `ANTHROPIC_AUTH_TOKEN`, `apiKeyHelper` or `ANTHROPIC_API_KEY`. With both unresolved, the `/v1/models` call isn't made. To confirm the cause, start a session with `claude --debug` and look in the debug log for `[gatewayDiscovery] skipped`.